Reports grouped or filtered by project and project tag in the Usage and Cost Analytics API suit these tasks:

- Ranking claude.ai projects to see which cost the most
- Getting numbers for a single project or a single code
- Charging project work back to a cost center, a client-matter number or another code
- Loading each project's usage and cost into your own systems

A project tag is a label on a project, such as `cost_code`. The feature is in beta and limited to Claude Enterprise organizations.